Generating 10+ Canva designs costs API calls, time and the user's attention, and a wrong date, a wrong channel or a change of mind about a theme means throwing that work away. One example is an owner who sees finished designs and says, "Oh wait, I didn't want any posts the week of the 15th, I'm traveling." For this reason the gotchas file of social-content-engine, a skill in Anthropic's small-business plugin, describes the calendar approval step (Checkpoint 1) as the cheapest place to catch misalignment.